"It's in a container now, so are we finished?" asks a developer whose real-estate listings importer lets Claude request shell commands to clean up feed files.

Not yet. With the Claude API's bash tool (`bash_20250124`), the application runs every command that Claude requests, and isolation in a container or virtual machine is the main control. Four additional controls belong on top of it:

1. **Validation.** Check each command before it runs, using an allowlist of permitted commands rather than a blocklist, which misses any command it didn't anticipate.
2. **Resource limits.** Cap the shell process's CPU, memory and disk, for example with `ulimit`.
3. **Logging.** Record every command and its output so that what ran can be audited.
4. **Redaction.** Strip credentials and other secrets from output before returning it to Claude.

A simple allowlist check only catches obvious mistakes, so the importer keeps its container as well.